**"Set a reminder for 24 hours from now" without tools**

"Set a reminder for 24 hours from now" is the example that the Claude Academy course "Claude with Google Cloud's Vertex AI" uses to show how a simple request becomes problematic for Claude without tools. Two things block it. Claude cannot tell what "24 hours from now" means unless it knows the current time, and even if it could calculate the right date, it has no mechanism to create the reminder.